**Will leftover scripts time out by themselves after a turn stops, or do I keep accruing runtime?**

Expect runtime to keep accruing. In a Claude Managed Agents session with async tools (beta), most stops, such as a refusal or the tool use limit, leave the agent's scripts open. Those scripts have no time limit, and the thread's status remains `running` while they work.

To end them, interrupt the agent. The budget behaves somewhat differently: when the session is at its budget, the server ends some scripts on its own. That covers some scripts, not necessarily all of them.